`roles/claude.user` and `roles/claude.admin` are predefined Google Cloud IAM roles that each contain every permission a self-hosted sandbox worker needs on Claude Models on Google Cloud (Anthropic managed). The third predefined role, `roles/claude.viewer`, falls short. It lacks `environments.processWork`, which authorizes polling for and handling work items, and it lacks `sessions.update`, which a worker uses to send tool results.